**Is an `http://` issuer still OK after upgrading self-hosted Claude Managed Agents? Currently on 0.17.0.**

No. When you upgrade from 0.17.0 or earlier, the new release doesn't start while an `issuer_url` begins with `http://`. The identity provider, the service that issues your callers' sign-in tokens, has to use HTTPS before the new release will come up. Make that move while the old release is still running.

One exemption exists: the mock sign-in provider from the quickstart. It doesn't have to move to HTTPS.